"And when can I see it?" asks a visitor to an astronomy club's stargazing helper, right after Claude has described Saturn's rings. To send that follow-up with its context, the C# developer must put Claude's earlier answer back into the conversation, but she holds it as response blocks and needs request blocks.

The Anthropic C# SDK converts between them with `new ContentBlockParam(b.Json)`, which builds a request block from a response content block `b`. Mapping that over the reply's `Content` and calling `ToList()` yields the `Content` of an `AssistantMessageParam`:

```csharp
List<MessageParam> messages = [new UserMessageParam { Content = "Describe Saturn's rings." }];
var first = await client.Messages.Create(new MessageCreateParams
{
    Model = "claude-opus-5-6", MaxTokens = 1024, Messages = messages,
});

messages.Add(new AssistantMessageParam { Content = first.Content.Select(b => new ContentBlockParam(b.Json)).ToList() });
messages.Add(new UserMessageParam { Content = "And when can I see it?" });
```

The file imports `System.Linq`, and the extended list is passed as `Messages` in the next Claude API call.